**Does Anthropic have worked guides for real applications, or only API reference material?**

*I'm scoping a project on Claude Platform and would rather start from something close to my use case than from a blank page.*

Yes. Anthropic's Claude Platform documentation includes in-depth production guides for five common use cases:

1. Ticket routing, meaning classifying and routing customer support tickets at scale.
2. Customer support agents, meaning context-aware chatbots.
3. Content moderation, including content filtering.
4. Legal summarization, which extracts key information from legal documents.
5. Commerce agents, covering shopping and merchant agents.

Each guide teaches how to build that use case with Claude. If your project resembles one of the five, start with the matching guide.